A freelance developer inherits an older Zoom integration from a marketing agency. It authenticates in a way that she has heard is on its way out, and she wonders whether others have faced the same switch.

They have. According to the rest-api skill of the Zoom plugin, a partner-built plugin in Anthropic's knowledge-work-plugins repository, the Zoom Marketplace JWT app type is deprecated for the Zoom REST API. The skill's checklist of common forum questions has a topic on migrating to Server-to-Server OAuth, abbreviated S2S OAuth, and lists two common asks:

- "How do I switch from JWT app type to S2S OAuth?"
- "What is `grant_type=account_credentials` and `account_id`?"

If the agency's app is of the JWT type, her task is this migration. The checklist's answer pattern for it covers the deprecation, the token request, and server-side storage and refreshing of tokens.